**Q: We barely have anything on some accounts. What does Claude hand back for those?**

A short, honest report instead of a full briefing. When data is sparse or missing, the Common Room plugin's account-research skill tells Claude not to fill the Account Overview template. Claude shows only what was returned and lists what's missing. If the company has no record at all, it says "Not in your workspace".

Outside information can still appear, but separately. Fields from Prospector, which holds companies that aren't in your workspace, go under their own label, and findings from web search go under theirs.